**How to Tidy and Combine Spreadsheets with Autosheet**

Among the jobs that the Autosheet plugin for Claude handles are cleaning up data, restructuring it into organized rows, columns and sheets, and consolidating multiple spreadsheets into one. The steps below show how to request that kind of work.

1. **Check your edit rights.** Autosheet works with any spreadsheet that you can edit, so confirm that you have that level of access to the Google Sheet.
2. **Grant access.** Authentication runs through OAuth, a standard by which you authorize an application to act on your account. With Autosheet, you grant access to your own Google Sheets.
3. **Copy the address.** Either the URL or the ID of the Google Sheet will do.
4. **Write the request in plain language.** An example is: "Clean up the data in this spreadsheet and restructure it into organized columns." Give Claude that prompt along with the URL or ID.
5. **Let the agent run.** Autosheet launches an agent on the spreadsheet. It first inspects what is there, then plans its steps and does the work.
6. **Read the result.** The agent reports back when it is done.

The plugin comes with six tools, which are the named operations available to Claude:

```
autosheet_start_agent_google_sheets_spreadsheet
autosheet_follow_up_agent
autosheet_get_agent
autosheet_stop_agent
autosheet_get_account
autosheet_copy_tab_from_one_spreadsheet_to_another
```